**Q: My shell exports `ANTHROPIC_AUTH_TOKEN` and nothing else. I figured the Go SDK only reads `ANTHROPIC_API_KEY`, so do I need to rename it?**

Leave it as it is. When `anthropic.NewClient()` in the Claude API Go SDK is called without arguments, it resolves credentials from the environment through any one of three sources:

- the `ANTHROPIC_API_KEY` environment variable,
- the `ANTHROPIC_AUTH_TOKEN` environment variable, or
- a profile created with the `ant auth login` command.

Your token is the second of these, so the default constructor is enough:

```go
client := anthropic.NewClient()
```

This argument-free form is the preferred one for local development, and it keeps the credential out of your code. An explicit key through `option.WithAPIKey` is needed only when you must inject a specific key.